"Stop the old install" is step 5 of replacing a Claude Enterprise MCP tunnel marked "This is a beta tunnel". Repeat it for each install of the old tunnel, and use that install's own name, which is `mcp-tunnel` by default. Watch both the name and the working directory: a removal command acts on the new install if it names `mcp-tunnel-3` or if it runs in that install's directory.